The mabl MCP server, offered as a plugin in the Claude marketplace, serves both users and their coding agents, according to its listing. The listing says it enables them to author, coordinate, execute and maintain automated end-to-end test suites. It also names two further capabilities, analyzing failures and generating custom reporting, and states that all evidence is retained for auditability.